**Formal or first-name: fitting the department's voice**

Legal departments do not all address their outside firms the same way. One opens formally with "dear counsel," while another uses first names and bullet points. Because of this variation, Claude is directed to look up the outside counsel directive style in the plugin's `CLAUDE.md` configuration file and write each status email in that voice. The direction appears in oc-status, the skill for outside counsel check-ins within the litigation-legal plugin of Anthropic's claude-for-legal GitHub repository.